# Which request lists your organization's rate limits? A guide by platform

List Organization Rate Limits, `GET /v1/organizations/rate_limits` in the beta organization API, returns the Messages API rate limits for your organization. The URL and the credentials depend on where you use Claude.

**If you call the Claude API directly,** send your API key as a bearer token to `api.anthropic.com`. The `anthropic-version` header is optional for this endpoint.

```bash
curl https://api.anthropic.com/v1/organizations/rate_limits \
    -H 'anthropic-version: 2026-10-21' \
    -H "Authorization: Bearer $ANTHROPIC_API_KEY"
```

**If you use Claude Platform on AWS,** sign the request with SigV4 using AWS credentials. The host name includes your region, and the request carries a session token header and an `anthropic-workspace-id` header.

```bash
curl https://aws-external-anthropic.$AWS_REGION.api.aws/v1/organizations/rate_limits \
    -H 'anthropic-version: 2026-10-21' \
    --aws-sigv4 "aws:amz:$AWS_REGION:aws-external-anthropic" \
    --user "$AWS_ACCESS_KEY_ID:$AWS_SECRET_ACCESS_KEY" \
    -H "x-amz-security-token: $AWS_SESSION_TOKEN" \
    -H "anthropic-workspace-id: $ANTHROPIC_AWS_WORKSPACE_ID"
```

**If you use Google Cloud (Anthropic managed),** the bearer token is an access token printed by `gcloud`, and the endpoint path follows a prefix that names your project and ends in `claudeOrganization/invoke`.

```bash
curl https://claude.googleapis.com/v1/projects/$ANTHROPIC_GOOGLE_CLOUD_PROJECT/locations/global/claudeOrganization/invoke/v1/organizations/rate_limits \
    -H 'anthropic-version: 2026-10-21' \
    -H "Authorization: Bearer $(gcloud auth application-default print-access-token)"
```

| Platform | Host | Credential |
|---|---|---|
| Claude API | `api.anthropic.com` | API key |
| Claude Platform on AWS | `aws-external-anthropic.$AWS_REGION.api.aws` | SigV4 signature |
| Google Cloud (Anthropic managed) | `claude.googleapis.com` | `gcloud` access token |

All three URLs end in `/v1/organizations/rate_limits`.